The Anthropic SDK's tool span is the current OpenTelemetry span while the SDK calls an MCP tool. An MCP server can add its own spans to your trace beneath that tool span when two things hold: the MCP client library sends trace context in `_meta`, and the server reads it. Python's `mcp` package does the sending from version 2.0, as does C#'s `ModelContextProtocol` package. The MCP SDKs for TypeScript, Go, Java, Ruby, and PHP don't send it on their own.